A holding company has several Microsoft directories left over from past mergers. Ravi, newly hired as a cloud administrator, finds no handover notes about which one his predecessor attached to the Claude organization or whether any was later detached.

The Claude Compliance API activity feed, `GET /v1/compliance/activities`, has a pair of types for this history. `org_entra_tenant_linked` (object `OrgEntraTenantLinked`) records that a Microsoft Entra tenant was linked to the organization. `org_entra_tenant_unlinked` (object `OrgEntraTenantUnlinked`) records that one was unlinked.

```
GET /v1/compliance/activities?activity_types[]=org_entra_tenant_linked&activity_types[]=org_entra_tenant_unlinked
```

Both objects carry an `entra_tenant_id` string, which is the directory (tenant) ID of the Entra tenant involved. Ravi matches that ID against his own list of directories to see which one each event concerns, and reads `actor` to see who did it. He requests further pages until `has_more` is `false`, because a page can hold fewer than `limit` activities when more remain.